**We have results from a project and want to write them up on LinkedIn without overselling. Does LinkedIn Posts Skills - Automations.app help with that?**

The skill for this is `linkedin-evidence-case-study-post`, part of the LinkedIn Posts Skills - Automations.app plugin on the Claude marketplace. Its listing says it drafts a truthful LinkedIn case study or results post, working from permission-cleared evidence, that is, material that has been approved for use. The draft carries three elements. A baseline gives the starting point that the result is compared with. A denominator gives the total that a rate or percentage is calculated from. A bounded conclusion limits the claim instead of generalizing it. The evidence must be cleared for the post to match the skill's stated purpose.